**My loop died on an API overload with tests still running**

*Python, Anthropic SDK, async tools. A brief overload killed my loop halfway through a background test run. I thought the client didn't retry at all. Do I write my own retry wrapper?*

The client already retries: by default, the Anthropic SDK retries a failed request 2 times. You can raise that number when you create the client:

```python
import anthropic

client = anthropic.Anthropic(max_retries=10)
```

This client retries a failed request up to 10 times. The higher number suits an async tool loop, which runs slow tools in the background while it keeps calling the Messages API. With more retries, a short API overload doesn't end the loop while a tool call is running. Anthropic's example loop uses 10 for this reason.